To resume a web search turn that the Claude API interrupted, Python code resends the original user message followed by `response.content` under the `assistant` role, and keeps the `web_search_20250305` tool definition unchanged. This example uses the Anthropic Python SDK with `claude-opus-5-6`:

```python
client = anthropic.Anthropic()
user_msg = {"role": "user", "content": "Research recent advances in battery chemistry"}

response = client.messages.create(
    model="claude-opus-5-6",
    max_tokens=4096,
    messages=[user_msg],
    tools=[{"type": "web_search_20250305", "name": "web_search", "max_uses": 10}],
)

if response.stop_reason == "pause_turn":
    messages = [user_msg, {"role": "assistant", "content": response.content}]
    continuation = client.messages.create(
        model="claude-opus-5-6",
        max_tokens=4096,
        messages=messages,
        tools=[{"type": "web_search_20250305", "name": "web_search", "max_uses": 10}],
    )
    print(continuation)
else:
    print(response)
```

The condition that triggers the second request is a `stop_reason` equal to `"pause_turn"`.